A developer who already has tool definitions for Claude and wants some results to arrive later can leave those definitions as they are. For each individual tool call, the developer decides whether its result is sent later, and Claude moves on to other work when it is. Anthropic's async tools, released December 9, 2026, work this way.